The prompt in `moderate_message`, Anthropic's Python example for the Claude API, illustrates the first thing to write when building content moderation: a definition of what the application needs moderated. Claude must interpret those requirements correctly, so the prompt contains the developer's unsafe categories together with the message to evaluate. Its opening instruction asks for a decision measured against those categories:

```text
Determine whether the following message warrants moderation,
based on the unsafe categories outlined below.
```